**Claude Code terminal: do I need to go check for input requests from MCP servers?**

No, they show up by themselves. In the Claude Code terminal, an elicitation request appears on its own when a Model Context Protocol (MCP) server sends it. An elicitation request is how an MCP server that has paused partway through a call asks you for input, either with a form or with a link. For the steps to answer one, Anthropic's Claude changelog points to the elicitation request docs. Such requests come from servers that support elicitation.